A city help line splits resident questions among four cooperating agents: roads, parks, waste and permits. Each carries 140 packaged procedures, and 40 of those are common to all four. The architect checked every agent separately, found each far below 500, and moved on.

That check used the wrong unit. In Claude Managed Agents, the maximum of 500 skills (reusable, filesystem-based resources of expertise that load on demand) applies per session, not per agent. Skills are counted once across all of the session's agents.

The correct count is the number of distinct skills. The 40 shared ones count once, and each agent adds 100 of its own, for a total of 440. The session fits. A fifth agent with another 100 unique skills would bring it to 540, over the cap, even though no single agent comes near 500.